A brewery's purchasing agent asks the owner to confirm a hops order while it keeps crunching last season's sales. The developer expected the question to halt everything, yet the status still reads `running`.

This is how Claude Managed Agents behaves with async tools (beta, header `managed-agents-2026-04-01`), where the agent makes tool calls from scripts. One call waiting on you isn't enough to idle a thread. While the agent responds, a script computes, or the server runs a call, the thread stays `running`.

Once the sales work can go no further and nothing can continue without an answer, the thread goes idle with the `requires_action` stop reason. At that point, read the `stop_reason.event_ids` array. It names every call that waits on you at that moment, so the owner's screen should handle more than one entry.